**Getting changes out when Cowork blocks `git push` or publishing**

A `git push` to `github.com` or a publish to `registry.npmjs.org`, `registry.yarnpkg.com` or `crates.io` can fail in a Cowork task because those hosts are download-only. The block is absent under the **Any website** or **All domains** settings, and in Claude Desktop deployments with an organization's own model provider. Where it applies, have Claude put its edits in a folder connected to the task, then go to that folder and look them over. The commit and push, or the publish command, is yours to run in a terminal on your own computer.